For Claude to answer a user from data that a tool fetched, the data has to reach Claude first, and the answer has to reach the user afterward. In an application that uses the Model Context Protocol (MCP), the application server handles both hops. It takes the tool result from the MCP client, includes it in a follow-up message to Claude, and relays Claude's finished response to the user.